**In what order should I set things up for Claude Managed Agents?**

*I've got an idea for an agent and no clue whether to begin with the sandbox, the prompt or the API keys. Is there a standard path?*

There is, and it has four steps. The Claude Managed Agents onboarding flow goes describe, agent, environment, session:

1. Describe the task: what the agent should do and what kicks it off, such as a person, an event or a schedule.
2. Configure the agent: tools, skills, model and system prompt.
3. Configure the environment, which is the sandbox.
4. Run a session, a live run of the agent.

The Console quickstart follows this same arc. In the onboarding flow, credentials are collected at the last step, during session setup.